**A colleague told me some company using Augment Code did a months-long project in two weeks. That sounds like hallway exaggeration, but is it roughly what was reported?**

Your colleague has it right. Anthropic's case study on Augment Code, which builds developer tools with Claude on Google Cloud, reports that one enterprise customer finished a project in two weeks when its CTO had initially estimated 4-8 months. Two details matter when you repeat the figure. It describes a single enterprise customer, so it is not presented as an average across Augment's customers. The 4-8 month baseline was also the CTO's initial estimate of how long the work would take. The case study gives the project as an example of the efficiency gains it attributes to Claude on Google Cloud at Augment.